Two days after an estimator confirmed a part's design, the customer emails a revised drawing, and the account manager asks whether the earlier sign-off still stands. In the Claude for Manufacturing plugin it does not. `approval-gates.md` lists four things that a yes at Gate 3 of Chain 1, the design confirmation, leaves uncovered. A later drawing revision is treated as a different part until someone has looked, so it re-runs the design step and comes back to Gate 3. The hours are derived after the yes and shown at Gate 4 with their basis. The price belongs to Gate 4 too. Any cost-down idea the model of the part produced stays internal and is never offered to the customer, through this gate or any other.